Transforming education and expanding opportunity for all children is the goal, and finding, developing, and supporting extraordinary leaders is the means. That mission belongs to the organization that worked with Anthropic on AI Fluency for K-12 Educators, a course on Claude Academy. The organization in question is Teach For America.